Priya is a freelance developer wiring a client's conference website to Zoom Events. She keeps seeing permission strings that look almost identical and wants to know how they are built before she asks for any.

The granular OAuth scopes reference in the partner-built Zoom plugin, part of Anthropic's knowledge-work-plugins GitHub repository, shows a steady pattern. A granular scope is the permission tied to a specific API endpoint. In the Zoom Events groups Files, Hubs, Registrants, Reports, Sessions, Speakers and Ticket Types, every endpoint has two scopes listed: a base scope shaped `zoom_events:<action>:<resource>`, and that same scope ending in `:admin`. Getting session information, for example, lists this pair:

```
zoom_events:read:session
zoom_events:read:session:admin
```

Here `read` is the action and `session` is the resource. The other actions in these groups are `write`, `update` and `delete`.